After a website has moved or relaunched, or once a visitor or a search tool has reported dead links, the site or one of its pages may need checking for broken links, dead links, 404 errors or missing images. The Claude marketplace listing for the Broken Link Checker plugin names a component meant for use before such a check: `broken-link-checker`.